The Unity high-level scenarios document belongs to the video-sdk skill of the partner-built Zoom plugin, which lives in Anthropic's knowledge-work-plugins repository on GitHub. It lists five scenarios for using the Zoom Video SDK with Unity: interactive virtual events, training simulators with a live instructor, support walkthrough spaces, product demo theaters, and experimental mixed-reality collaboration. The Zoom plugin itself is a Claude plugin for planning, building and debugging Zoom integrations.